# Team memo: which Claude model handles compaction requests

**Rule.** Our gateway sends each compaction request to the same model that the conversation uses. This covers every Claude API conversation in which we return thinking blocks and keep turns after the compaction block. Compaction is in beta and uses the header `compact-2026-09-04`.

**Reason.** Models with preserved thinking check earlier thinking blocks against the conversation that produced them. Thinking in kept turns, the turns after the block, remains valid only if the compaction ran on a model with preserved thinking. The requirement reaches back over all compaction requests made since the thinking block was produced. Matching the conversation's model is one way to meet it, and it is the one we chose.

**Supported models.** Compaction with preserved thinking supports these:

- `claude-fable-5-2` and `claude-fable-5-1`
- `claude-mythos-5-2` and `claude-mythos-5-1`
- `claude-opus-5-6` and `claude-opus-5-5`
- `claude-sonnet-5-6` and `claude-sonnet-5-5`
- `claude-haiku-5-5`

**Repeated compaction.** Long sessions get compacted more than once. The second block absorbs the first summary and each message that follows it in the compaction request, while turns we withhold from that request are kept turns of the second block. Suppose a conversation on `claude-sonnet-5-5` holds a turn that we keep through two rounds. Its thinking lasts only if both rounds ran on a model with preserved thinking, so a correct second round can't make up for a wrong first one.

**Limit of the rule.** Routing alone isn't sufficient. Kept turns must also directly follow the summarized messages and be sent unchanged, and `system` and `tools` must not change, apart from a `defer_loading: true` tool that nothing has referenced.